A corporate secretary has been told the directors will sign off on dissolving the company this afternoon. He asks Claude for the consent, gets a stop message, and needs to know how to move forward.

When a major action meets a same-day signature request, the written-consent skill of the corporate-legal plugin (anthropics/claude-for-legal) tells Claude to stop and decline to mark the consent ready to sign. Claude is to draft nothing until the user explicitly picks one of two paths.

On path 1, Claude drafts, outside counsel reviews, and signatures follow. The message calls this the normal path for a major corporate action. Path 2 applies when outside counsel is already on the deal and has cleared the draft path. The secretary says who reviewed and when, and Claude proceeds with a note that outside counsel has the draft.